**The `claude-desktop` package and Anthropic's apt repository**

`claude-desktop` is the standard Linux package for Claude Desktop, including deployments on third-party (3P) providers. Installing it adds Anthropic's apt repository to the device. From then on, `apt upgrade` installs new versions from `downloads.claude.ai`, and unattended upgrades do the same on devices that have them turned on. The managed-configuration key `disableAutoUpdates` doesn't change this, whatever its value. The offline package for Linux doesn't add the repository, but if the device had the standard package earlier, remove the repository that it added.